Before committing to an SDK, a developer at a furniture maker wants to try a few raw calls that inspect and adjust how Claude behaves in the company's Slack. She needs to know what each cURL command must carry.

The calls go to the Claude Tag API, a beta that manages Claude Tag in Slack for Claude Enterprise organizations only. Three headers belong on every request: the key, the API version and the beta name. A fourth, `content-type`, is added only when the request has a JSON body. Anthropic's samples read the key, an Enterprise Admin API key, from the `ANTHROPIC_API_KEY` environment variable, and her script can do the same:

```bash
# every request
common=(
  -H "x-api-key: $ANTHROPIC_API_KEY"
  -H "anthropic-version: 2026-10-21"
  -H "anthropic-beta: experimental-claude-tag-2026-10-21"
)
# only a request with a JSON body
json=(-H "content-type: application/json")
```

Leaving out `anthropic-beta` turns every response into a `404`.